**Decision guide: does the Benevity plugin fit the task?**

Three questions help a Claude user decide whether the Benevity plugin, listed on the Claude marketplace, matches what they want to do.

**1. Is the goal to find a nonprofit to support?**
If so, the plugin is aimed at that need. It exists for finding and engaging with verified nonprofits, and it lets a user search for trusted causes. The search serves someone choosing where to donate as well as someone choosing where to volunteer.

**2. Is Benevity's database the right pool to search?**
The plugin searches Benevity's own database. According to the marketplace listing, that database holds more than 2.3 million verified nonprofits. The listing's description reads in full: "Search for trusted causes to donate to or volunteer with from Benevity's database of more than 2.3 million verified nonprofits."

**3. Do the two tools cover the work?**
Benevity's plugin comes with a pair of tools. One is called Benevity Nonprofit Search, and the other is called Benevity Get Nonprofit Details. A task that consists of searching for nonprofits and getting details about them lines up with those two names. No other tool appears on the plugin's list.

A user who answers yes to all three questions can go to claude.com/marketplace/plugins/benevity, where the listing offers an "Add to Claude" link that opens in a new tab.